A platform administrator runs agents for several departments on the Claude API, some on earlier models with 200K-token windows and some on 1M-token windows. She has been drafting two separate playbooks, one for runs that halt and one for runs whose answers get vague.

One approach covers both groups: keep the agent's working set small enough that the window does not fill. Then 200K-window models don't stop mid-task and 1M-window models don't degrade. Three strategies do this, all with first-party API support:

- Compaction distills the context window's contents into a high-fidelity summary.
- Tool-result clearing drops old, re-fetchable tool results while keeping the record that the call happened.
- Memory has the agent write notes to persistent external storage, tracking progress across tasks and sessions.

They work in different ways, so her playbook should map each one to the part of a department's workload that it helps.